Three numbers govern how much data a single chart should carry in a self-contained HTML dashboard: under 500 points for each series on a line chart, under 50 categories on a bar chart, and at most 1,000 points on a scatter plot. When a line series runs longer, it is downsampled; when scatter data is larger, sampling is used. These figures are the chart performance guidelines of the build-dashboard skill, which belongs to the data plugin in Anthropic's knowledge-work-plugins repository.